"QUEUED for [professor]." is the marking an intake summary receives when a law school clinic supervises through a formal queue. Separately, a mentioned deadline, a domestic violence indicator or immigration status at issue can act as a trigger for a supervision flag. The flag is noted only if the clinic's CLAUDE.md configuration file enables a formal queue or configurable flags and a trigger is present. In Anthropic's claude-for-legal legal-clinic plugin, this check is Step 6 of `/legal-clinic:client-intake`, and its results go in the summary's Supervision flags section.